The report generated by `evaluation.py`, the evaluation script of the mcp-builder skill in Anthropic's anthropics/skills repository, includes a part called Summary Statistics. It covers the whole run against an MCP server and has four figures: accuracy, given as correct/total; average task duration; average tool calls per task; and total tool calls. Per-task results are reported alongside these aggregate numbers.